**Stable and beta code in the Anthropic SDK for Rust, compared**

Anthropic's Rust client library, developed in the anthropics/anthropic-sdk-rust repository, has hand-written code for stable features and for features that are in beta. Its CLAUDE.md file describes how the two relate.

| Aspect | Stable | Beta |
|---|---|---|
| Helpers | in `src/helpers/` | under `helpers::beta` |
| Name of a twin | its own name | the stable twin's name with `Beta`, as in `BetaMessageStream` |
| Stream types | in `src/helpers/messages` | aliases in `src/helpers/streams.rs` |
| Code that cannot be generic | written out | written out again, with a long copy in a `beta.rs` beside it |

**What they share.** Stable and beta use one generic type, and its type parameter never has to be written. The stream types and their beta aliases are both public in `streaming`, which is the exception to the rule that a file's path is its module's path. Code that several helpers share goes in `src/helpers/internal/`.

**How duplication is handled.** What cannot be generic is written out twice, and new code does not use a macro for this. New code also has no `macro_rules!` where plain code will do, and the stated reason is that users read the code.

**What stays separate.** A stable request type and its beta copy have no public conversion. The conversions that the crate does offer have defined meanings: `From` cannot fail and loses nothing unless its docs list what it drops, `TryFrom` checks, and `from_raw` is the visible way not to check.